**Priority or standard capacity for a request**

Anthropic serves Claude API requests at different service levels, and priority capacity can be used only where it is available. Whether an individual request in a beta Message Batch draws on priority capacity or on standard capacity is decided by an optional setting in its `params` whose value is `"auto"` or `"standard_only"`. That setting is named `service_tier`.